**Q: All my tool functions are non-blocking already, so Claude carries on thinking while they execute under the SDK tool runner, right?**

No. Two different things share the word "async." An async function is a construct in your own code, such as a Python function written with `async def` and decorated with `@beta_async_tool` for the async client. Async tools are a Messages API feature that lets Claude continue working while a slow tool runs. One has no connection to the other.

The tool runner, which is in beta, doesn't support the Messages API feature. However you define the function, Claude waits for each tool's result when the runner is driving. To have Claude continue during a slow call, use async tools with a loop that you write yourself.